**`inference_data_privacy` in Update Workspace**

`inference_data_privacy` is an optional object in Update Workspace (`POST /v1/organizations/workspaces/{workspace_id}`, Claude API beta organization API). It changes where the Workspace's retained inference data and transcript copies go, and whether Anthropic's human review applies. Its members are `human_review`, `safeguards_storage` and `transcripts_storage`. Using it requires the `efs-2026-10-01` value in the `anthropic-beta` header. An omitted member is unchanged, and null is not accepted for the object or for any member.

```
POST /v1/organizations/workspaces/{workspace_id}
anthropic-beta: efs-2026-10-01

{ "inference_data_privacy": { "human_review": { "type": "enabled" } } }
```